**Q: Since Anthropic's Claude Cowork study looked at organizations, can I treat its numbers as a pure picture of workplace use?**

Not quite. The May 2026 sample did cover use among external organizations and not individuals, so that part of your understanding holds. Still, Anthropic cautioned that the sampled Claude Cowork sessions included some personal, non-work activity. Personal assistance, hobbies, and companionship-style conversations together made up roughly 5% of sessions. Because of that mix, Anthropic said the sample doesn't purely represent workplace activity. If you cite the category shares from May 11–31, 2026, it is more accurate to call them shares of sampled Cowork sessions than shares of workplace tasks.